Halfway through a sync job at a large bank, the third page of results failed with `409`. Tomasz, who maintains the job, was fetching the ranked list of team groups that have their own Claude Code configuration, and a colleague had changed the ranking while the job was running.

The job uses `GET /v1/organizations/claude_code/managed_settings/rbac_groups` from the Claude Code Managed Settings API, which is in beta and limited to Claude Enterprise organizations. The endpoint returns RBAC (role-based access control) Groups highest precedence first, one page at a time. If that order changes between pages, the request returns `409`.

The fix is to list again from the first page. Tomasz should have the job discard the pages it has collected, send a fresh request with no `page` parameter, and follow the new `next_page` tokens rather than retrying the failed page.